**Q: We might try more than one of the webhook-started sandbox providers in claude-quickstarts, Vercel included. I figure each needs its own `ant apply` run. Correct?**

Not correct. The five webhook-started providers share one directory, `managed-agents/self-hosted-sandboxes/webhook-demo/`, so the setup is run once whichever of them you deploy. From that directory:

```sh
ant apply .
```

The command reads the agent definition from `agents/webhook-demo.md` and the environment definition from `environments/webhook-demo.yaml`. It shows you the plan, and once you approve, it creates the self-hosted environment (the work queue that sessions are claimed from) and the demo agent. Both IDs are recorded in `claude-lock.json`, which the later Vercel deploy and test steps read.